**Q: So my understanding is that the bash session in Managed Agents persists between calls, and that a call can reset it without running any command. Have I got that right?**

You have. In Anthropic's beta Managed Agents API, the `bash` tool of the `agent_toolset_20260401` toolset works with a persistent bash session on the runner side. Calling the tool with `restart=true` and no `command` restarts that session instead of running a command:

```json
{"restart": true}
```

Subsequent calls made without `restart` run against the fresh session. This is the only case in which `command`, the shell command to execute, is left out of the input; a normal invocation supplies it.